**Live inputs to the `tools` array**

`tools` becomes unstable when it is built from live state: connected MCP servers, plugins, permissions or a feature flag. If that state changes between request 1 and request 2, the Claude API receives a different tool set, which counts as an edit on preserved thinking models such as Claude Fable 5.2 and Claude Mythos 5.2. Descriptions and schemas rendered with dynamic content are a second source of the same drift. Array order alone isn't one, since tools are compared as a name-keyed set.